A running agent session on Claude Platform is not closed to input. Partway through, a developer may want to watch responses as they arrive, pass along a new event, change the direction of the work, or halt it. Claude Managed Agents (beta) allows all of these while the session is still running. The mechanism is the session event stream, which is also where an outcome-oriented session (one iterating toward a defined result) reports its progress.